**We have one `gcp_id_token` entry on our self-hosted Agent Proxy covering several hosts. I assumed each host gets its own URL as the audience. Is that right?**

No, every host gets the same audience. On the claude.ai custom connector form, choose the credential type **GCP workload identity IAP** and enter the audience your service expects in **Audience**. If you leave the field empty, the first host's URL becomes the audience.

Because that single value goes to all hosts, the secrets file entry has to permit it. The entry's `audiences` field names, per allowed host, the only audiences a token may be for, and with none listed the audience must be the host's own URL. So list the audience for each host whose URL differs from it, and for each host that already has audiences listed.